**Ask an architect: can a different model write our compaction summaries?**

*Our document-review agent runs on Claude Fable 5.1 and its conversations get very long. We want our own summary prompt, and ideally another model doing the summarizing. What does the Claude API allow?*

Start on the server. Claude Fable 5.1 has preserved thinking, where replayed `thinking` blocks are checked against the conversation that produced them, and the first choices for an overlong conversation are server-side compaction or context editing. Your prompt has a home there: compaction's `instructions` parameter takes a custom summarization prompt.

The rest depends on which kind of compaction you use.

| | Threshold compaction | On-demand compaction |
|---|---|---|
| Summary writer | The model named in the request | Can be another supported model |
| Earlier thinking | Left out when `instructions` are custom (on models with preserved thinking) | Always read by the summarizer |

Only on-demand compaction lets you pick a separate summarizer, and the choice has a consequence. The thinking in kept turns stays valid only if every compaction request since that thinking was produced ran on a model with preserved thinking. A single request on a model without it breaks the condition.

On-demand compaction comes with the `compact-2026-09-04` beta, whose append-only form serves background and keep-tail compaction. Confirm availability first; the Compaction and preserved thinking page lists the models and platforms. If your agent also learns tools mid-session, changes a tool under the same name, or uses connectors that re-list, the append-only form for those cases is the `inline-tools-2026-09-15` beta, again subject to platform availability. Treat each beta as one more scheme to measure.